A 3D-printing bureau jumped several versions when it upgraded its print-preparation agents from 0.16.x, and now it wants to go back. Since then it has raised a session size limit, and its sandboxes run on Google Kubernetes Engine (GKE).

Returning to self-hosted Claude Managed Agents 0.16.x or earlier has three extra constraints. First, after a redeploy of the old release, sessions that the new release served can fail or end and can lose their `/workspace` files. Second, the release doesn't start with `limits.max_event_read_bytes` or `limits.max_model_request_bytes` set, so neither value gets copied into the old configuration. Third, with sandboxes on GKE, the return is an option only if the cluster is still on GKE 1.35, whether the bureau redeploys or restores a database backup.